Competitors, prompts, and topics each have a matching add tool and delete tool in one brand visibility plugin for Claude: `add_competitors` and `delete_competitors`, `add_prompts` and `delete_prompts`, `add_topics` and `delete_topics`. For prompt attributes the pair is `add_prompt_attributes` and `archive_prompt_attributes`, and for removing a project there is `delete_project`. These nine tools belong to OpenLens and appear on its Claude marketplace page.